An IT administrator has set up diagnosis code lookup and policy search for a review team but has not yet connected provider lookup. He asks whether reviewers can start with two out of three.

They cannot. The Prior Authorization Review skill in the anthropics/healthcare repository requires all three MCP connectors, the data connections it uses for validation: CMS Coverage for policies, ICD-10 for diagnosis codes and NPI for provider verification. If one is unavailable, the Intake & Assessment subskill tells Claude to display this error: "MCP Connector Unavailable - Cannot access required healthcare data connectors. This skill requires all three MCP connectors (CMS Coverage, ICD-10, NPI) to function. Please configure the missing connectors and try again. See README Prerequisites for setup instructions."

Claude then exits the subskill and returns to the main menu. The administrator should configure the NPI connector using the README Prerequisites and try again.